**How to finish a Claude Enterprise seat type migration**

Anthropic is retiring the Standard and Premium seat types for Claude Enterprise and converting them to one usage-based seat, called Claude Enterprise, with usage billed at API sticker price. Anthropic performs the conversion, so an admin does nothing to trigger it. Users may be unable to reach Claude while it runs. Once Anthropic has completed the migration, work through these steps.

1. **Sign out of Claude and sign in again.** This applies to every employee in the organization: the Primary Owner, all Owners and all Users. A fresh login refreshes the experience and makes sure that no legacy settings are still cached. Administrators are included, so do it yourself as well.

2. **Tell the rest of the organization to do the same.** A user who stays logged in has skipped a required post-migration step.

3. **Open Organization settings → Billing.** Confirm that the number of Claude Enterprise seats matches what you expect. Billing line items now carry the seat type name "Claude Enterprise" where they used to say Standard or Premium, so seeing the new name there is expected.

4. **Spot-check Organization settings → Members.** Users should be assigned the Claude Enterprise seat. Seats convert in place, so there are no invites to re-send.

5. **Review Organization settings → Usage.** Verify that the org-level and individual spend caps carried over. After migration these limits count all usage, and a $0 limit blocks access.

6. **Check SCIM group mappings if you use them.** SCIM provisions accounts from your identity provider. If group mappings are enabled, confirm that group assignments reference the new seat type.